Every `GET` request and every validation request in the Claude API's Plugins API draws on one allowance of 300 requests per minute. That allowance is counted for the organization in which the key was created, and a key without its own organization is counted against the parent organization. Paging through List Plugins at `GET /v1/organizations/plugins` therefore uses the same budget as other Plugins API reads. Only Claude Enterprise organizations without HIPAA readiness enabled can call this API; Claude Platform (Claude Console) organizations cannot.